Months after an abstraction project ends, a reviewer at a cancer registry may open a FHIR record and ask which words in the original note support it. A project manager planning the work wants to know whether that link survives conversion. With the clinical-note-extract skill from Anthropic's anthropics/healthcare repository, it does.

Each extracted field includes a `span`, the verbatim text from the note that backs the value, and a `location`. Together they form the field's provenance. In the skill's optional FHIR export, `span` and `location` go into `Condition.note` or into a provenance extension; the skill allows either destination. The export runs on records that have already been through validation, where every non-null field's `span` is checked for appearing verbatim in that note's source text.